Two digest-pinned images carry a local Anthropic MCP tunnel. One is the tunnel agent, cloudflared:

```yaml
    image: cloudflare/cloudflared@sha256:6b599ca3e974349ead3286d178da61d291961182ec3fe9c505e1dd02c8ac31b0
```

The other is Anthropic's proxy, pulled from `us-docker.pkg.dev/anthropic-public-registry/images/mcp-proxy` with its own `@sha256:` digest. That container gets `./config/mcp-proxy.yaml` mounted read-only at `/etc/mcp-proxy/config.yaml`, which its `-config` argument points to, and `./data` mounted read-only at `/data`. Both services are defined in the `docker-compose.yaml` that the `/create-docker-mcp-tunnel` command of the mcp-tunnels plugin produces.